Zoom Meeting SDK Web Component View, which embeds a Zoom meeting in a container element, supports twelve features according to the table in the Zoom plugin's Component View skill. They are Audio/Video, Screen Share, Chat, Virtual Background, Breakout Rooms, Cloud Recording, Closed Captions, Live Transcription, Waiting Room, Gallery View, Reactions and Raise Hand. Every row in that table is marked as supported.